**Saving a streamed Claude reply to my database**

*Hey! I'm building a chat history feature in Go. I stream from the Claude API, and when it's over I want one finished object to store. Should I glue the text pieces together by hand?*

The Go SDK can assemble it for you. Declare an empty `anthropic.Message{}` before the loop and feed it each event with `message.Accumulate(stream.Current())`:

```go
stream := client.Messages.NewStreaming(ctx, params)
defer stream.Close()
message := anthropic.Message{}
for stream.Next() {
    if err := message.Accumulate(stream.Current()); err != nil { log.Fatal(err) }
}
if err := stream.Err(); err != nil { log.Fatal(err) }
// message.Content now has the complete response
```

There are two error checks: `Accumulate` returns an error inside the loop, and `stream.Err()` is checked after it. Once both pass, store `message.Content`.